An alert about an unreachable S3 bucket lands in the low-priority queue of a parts-catalog assistant, where tickets usually wait two or three days. Six dealerships have that bucket and its key saved on their Amazon Bedrock projects.

Two or three days is too long. The bucket serves Enterprise Frontier Safeguards (EFS), which keeps retained Claude prompts and responses in customer-controlled storage. When an EFS bucket or key becomes unavailable, access has to be restored within 24 hours. Past that point, the end customers can lose access to the models that EFS covers.

The exposure follows the storage: it reaches every end customer who uses that bucket and key, so all six dealerships are at risk from one outage. The on-call rules should treat an unavailable key the same as an unavailable bucket and route either alert to someone who can act inside the 24-hour window.